Service account keys, a type of Claude Developer API key, are the right choice when a shared or unattended workload has to use a key. Their advantage is continuity: one person leaving doesn't stop the key from working. Personal keys cover the opposite case, a tool that asks for a key and that nobody but you runs. Who runs the workload is the deciding question between the two types.